An engineer who joined a team last week has inherited a service that listens to Zoom over a persistent connection. Something is failing, and he does not know where to look first.

The WebSockets preflight runbook in the Zoom plugin for Claude (anthropics/knowledge-work-plugins repository) supplies an order. Five numbered checks come first:

1. OAuth token generation.
2. Subscription configuration.
3. Connection URL and auth.
4. Runtime reliability.
5. Event processing semantics.

The sequence starts with obtaining a token and ends with how the code handles the events it receives. Three further parts follow the checks: quick probes that test the token, the connection and reconnection; a fast decision tree that links symptoms to likely causes; and a guardrail comparing WebSockets with webhooks. The runbook is intended for use before deep debugging begins.